Tomás, a freelance developer, often ends a Claude Code task without having edited anything, and he does not want linters to run when there is nothing to check. The example `code-quality` plugin in Anthropic's plugin-dev plugin (repository anthropics/claude-plugins-official) handles this case at the top of its `Stop` hook script, `validate-commit.sh`. After `set -e`, the script tests whether `git status -s` returned an empty string, which means that there are no uncommitted changes:

```bash
set -e

# Check if there are any uncommitted changes
if [[ -z $(git status -s) ]]; then
  echo '{"systemMessage": "No changes to validate. Task complete."}'
  exit 0
fi
```

On a clean working tree it prints that JSON message and exits 0, so the file search and the linters further down are never reached.